**How do I make CI catch code that invalidates Claude's preserved thinking?**

Run your real Claude API sessions in the build, and put two things on every request: the beta header `thinking-binding-controls-2026-08-01`, and `thinking.block_binding.prefix_mismatch_behavior` set to `"error"`.

```json
{
  "thinking": {
    "type": "adaptive",
    "block_binding": {
      "prefix_mismatch_behavior": "error"
    }
  }
}
```

If your code alters content ahead of a thinking block in one of those sessions, the block fails the prefix check, the API returns the 400 "bound to a different conversation" error, and the build fails.

Which sessions you pick matters. Plain back-and-forth turns never exercise the code that rewrites history. Cover sessions that compact the conversation, add tools partway through, change instructions, switch models, or resume a saved conversation.